# Design note: a "reverse roles" switch for advisor tool benchmarks

**Proposal.** A Python benchmark harness runs the Claude advisor tool (beta, Messages API), in which an executor model works on the task and consults an advisor model for a plan. A new switch would rerun each pair with the two models exchanged.

```python
def request_fields(executor, advisor):
    return {
        "model": executor,
        "tools": [
            {"type": "advisor_20260301", "name": "advisor", "model": advisor}
        ],
    }

forward = request_fields("claude-sonnet-5-6", "claude-opus-5-6")   # valid
backward = request_fields("claude-opus-5-6", "claude-sonnet-5-6")  # invalid
```

**Problem.** Compatibility has a direction. A Claude Sonnet 5.6 executor may consult Claude Opus 5.6, but `backward` gets a `400 invalid_request_error`, because Sonnet 5.6 is missing from the advisors that Opus 5.6 accepts.

**Decision.** The switch is enabled only for these groups, whose members can advise each other:

1. Claude Opus 5.6, Opus 5.5 and Opus 5, in every direction. Outside the trio, these executors take only Mythos and Fable 5.2, 5.1 and 5. All Opus 4.x, Sonnet and Haiku advisors are excluded.
2. Claude Opus 4.8 and Opus 4.7. Either one can sit in either field.
3. Claude Haiku 5.5 and Claude Sonnet 5. Each can advise the other, and each can also advise itself.
4. A Claude Fable model and the Claude Mythos model with the same version number (5, 5.1 or 5.2). The two have identical advisor lists and advise the same executors.

**Cases the switch must refuse.** An Opus 4.8 or 4.7 executor does not accept `claude-opus-4-6`, `claude-sonnet-5`, `claude-sonnet-4-6` or `claude-haiku-5-5`. A Haiku 5.5 executor advised by Opus 4.8 is therefore valid, and its reverse is not. A Sonnet 5 executor advised by Opus 4.7 is one-way for the same reason.